"Agentic harness" is the term for the layer that surrounds a model, provides it with tools, and manages the context that the model sees. Claude Code is such a layer. Its agentic loop, the cycle of gathering context, taking action and verifying results, is powered by two components: models, which do the reasoning, and tools, which carry out the actions.